# Questions from a chat product team about Claude's wait tool

These answers cover async tools on the Claude Messages API, which need no beta header of their own. An application answers a slow custom tool call with `status: "running"` and delivers the outcome later. Claude, for example `claude-opus-5-6`, calls the declared `wait` tool when it has nothing else to do or say, and the application may hold that call by leaving it unanswered.

**A user typed while we held `wait`. What do we send?**
Stop holding, answer the wait call, and include the user's words in that same message. When some call is still running, Anthropic recommends extending the answer's `content` with a space and this passage:

```text
If a message from the user follows that you have not answered and it needs a tool call, make that call now. Otherwise write your reply in a response with no call, even if you can only say that the work is still running. Do not call wait in that response.
```

**Where do the user's words sit in that message?**
They go last. Every `user` message lists its `tool_result` blocks ahead of any text. The order of the result blocks relative to each other is free.

**What if the user writes while Claude is calling other tools?**
No wait call exists at that point, so the passage has nowhere to go, and Claude's reply frequently fails to reach the application. A message that isn't urgent is better kept until a response calls only `wait` or ends the turn.

**Can the interface rely on a status line before each `wait` call?**
It can't. Whatever Claude writes ahead of a `wait` call is not always delivered as a `text` block.